A wedding-venue directory offers three research tiers, basic, plus, and premium, and its developer maps them to `low`, `medium`, and `high` effort on Claude Fable 5.2, expecting each step to buy a better report. Anthropic's November 3, 2026 runs of pre-release Fable 5.2 on DeepResearch Bench II, a research-agent benchmark, show uneven steps on the 44 fully graded tasks.

`low` scored 54.5% at $1.50 USD per task and `medium` scored 55.0% at $2.20 USD. The task-by-task difference, taken before rounding, was 0.6 points, and its 95% interval of -0.6 to 1.8 includes zero. `high` gained 3.3 points over `low` (1.7 to 4.9) at 3.2 times the cost.

Those results support a basic tier at `low` and a premium tier at `high`. The plus tier needs her own test to show that it delivers anything extra.